**Backlog grooming: four homemade workarounds that Claude Platform features can replace**

**Ticket 1: the summarizer script.** We shorten long Messages API conversations with our own prompt. On-demand compaction, released in beta on the Claude API on September 14, 2026 with the `compact-2026-09-04` header, does this job. We send the top-level `compaction` parameter at a moment we choose, possibly in the background, and receive a signed `compaction` block. Later requests put the block first in place of the summarized messages. Our requirement to keep the last few turns verbatim is met, since recent turns can follow the summary word for word, and on models with preserved thinking their thinking can stay valid. *Decision: prototype.*

**Ticket 2: rebuilding `tools` when a schema changes.** A beta from September 22, 2026 (Claude API, header `inline-tools-2026-09-15`) let a `tool_addition` block in a mid-conversation system message hold `tool: {"type": "tool_definition", "definition": {...}}`. New tools, changed schemas, and newer server tool versions can arrive without editing `tools` or invalidating the prompt cache. Adding and removing tools by reference uses the same header. *Decision: prototype.*

**Ticket 3: testing whether the `diagnostics` key exists.** Our parser treats a missing key as "cache diagnostics off." The field became always present on September 18, 2026 for requests with the `cache-diagnosis-2026-04-07` header, and on September 23 for all `POST /v1/messages` responses. It is `null` when the request had no `diagnostics` object. *Decision: fix now by checking for `null`.*

**Ticket 4: the session-tailing script.** `ant` CLI 1.32.0 (September 10, 2026) added `ant beta:sessions connect`, which follows a Claude Managed Agents session live, sends messages, and allows or denies calls awaiting approval. `--web` opens the session in a locally served Claude Console session viewer instead. *Decision: delete the script.*